Repeating old pictures inside a new message is unnecessary when asking Claude a follow-up about them. If the first turn showed two product photos, a later turn can attach just the new photos and ask, "Are these similar to the first two?" The new ones are added as `image` blocks in the same way as before. This works because, in a multi-turn Claude API conversation, Claude can refer to all images from earlier turns, so the later `user` turn's content carries only what is new.